**Tool-result clearing is lossless under one condition**

Tool-result clearing on the Claude API removes old tool outputs from the context window and keeps the record that the calls took place. It loses no information as long as the tool is re-callable. A research agent whose earlier `read_file` result has been cleared, for instance, can call the tool again and get the document back. The guarantee rests entirely on that condition, so it does not extend to results that the agent has no way to fetch a second time.